A warning that the cached policy is in effect, seen in an interactive Claude Code session or in the Code tab of Claude Desktop, means the startup fetch of organization settings failed but the stored copy hasn't expired. For planning, count on that copy lasting 24 hours from the most recent successful fetch. This is the expiry window for cached server-managed settings.